**"Do the tests survive?" in the feasibility prompt**

"Do the tests survive?" is the third call in the feasibility prompt (00) of Anthropic's Claude Code Migration Kit. According to the prompt, tests that hit the public surface come along in a language migration, whereas tests that import internals die with the old language. Claude counts both kinds and gives three examples of each. The prompt calls this "a gate, not an observation," because the migration has no exit condition without a judge that runs against both the old and new code through the public surface.